**Q: Our contracts live in SharePoint. Am I right that I have to download one as a PDF before the review-contract skill in Anthropic's legal plugin can read it?**

No download is required. The review-contract skill in the Legal Productivity Plugin (anthropics/knowledge-work-plugins) is invoked like this:

```
/review-contract <contract file or URL>
```

It accepts a contract in three forms. You can upload a file, such as a PDF, a DOCX or another document format. You can supply a URL to a contract in your CLM (contract lifecycle management system), in cloud storage such as Box, Egnyte or SharePoint, or in another document system. You can also paste the contract text directly into the conversation. If you provide no contract at all, the skill tells Claude to prompt you for one.